An IT administrator wrote a homemade script that added entries to a developer's Claude Code plugin records, and one entry ended up under a badly formed name. The developer now reports that `claude plugin list` prints `install records under names that no version of Claude Code can use were removed from installed_plugins.json`.

The note means that a record in `installed_plugins.json`, Claude Code's list of installed plugins, was stored under a key that isn't a valid plugin id. No version of Claude Code can use such a record. Claude Code handles it by copying the unusable records into a file named `installed_plugins.set-aside.<date>.<hash>.json`, whose path the note prints, and dropping them from the list.

Everything else in `installed_plugins.json` loads normally. The administrator can open the `.set-aside` copy to see which records were removed.